Account, path and name are the three tests that an `anthropic-efs-*` IAM role faces at a customer-held Amazon S3 bucket for Enterprise Frontier Safeguards (EFS). The role has to belong to the account that owns the bucket, carry no path, and fit `anthropic-efs-<role_digest>-*`, where the digest is the bucket's own 20-character value. Failing any test means a deny on `s3:*`, enforced by the bucket policy statements `OnlyThisStacksAnthropicRoles` and `NoAnthropicRoleUnderAPath`. Customers avoid locking out their own roles, including the one running Terraform, by leaving `anthropic-efs-` out of both name and path.